Hive records are missing from a beekeeping adviser's sandbox, although the agent's instructions describe a folder for them. The developer had copied the worker configuration from another project that never kept notes.

That configuration turned memory off. On Claude Managed Agents (beta), a self-hosted `EnvironmentWorker` disables memory support when its sync interval is `None` in Python (`memory_sync_interval`), `null` in TypeScript (`memorySyncIntervalMs`), or `-1` in Go (`MemorySyncInterval`). Such a worker neither downloads nor syncs memory stores. A session with stores attached then runs without them, while its system prompt still describes them to the agent.

The disabled value suits only workers whose sessions attach no memory stores. For the beekeeping adviser, the developer removes it to get the 15-second default, or supplies an interval of at least 5 seconds.